An incident responder finds that an agent changed a customer record. The database shows the change, but she cannot tell which request started it or what the agent did along the way. What she lacks is traceability, as Anthropic's Zero Trust guide for AI agents defines it. Logs capture individual actions; traceability connects them into complete sequences and links each agent decision back to the original triggering event, enabling root cause analysis and accountability during investigations. The guide distinguishes it from auditing. Auditing captures events on the systems and services that agents interact with, while traceability gives insight into the agent actions themselves, such as internal actions, tool calls and sub-agent spawns. The guide's tiers differ in how much traceability an organization requires.